**Two cases in my switch. Enough for approvals?**

*Claude Managed Agents, TypeScript. I handle `agent.custom_tool_use` and `session.status_idle`. The agent also has built-in tools under the `auto` permission policy.*

Those two cases leave a gap. Built-in tools emit `agent.tool_use` and MCP tools emit `agent.mcp_tool_use`, so your loop never answers their approval requests. A call pauses with `evaluated_permission` equal to `"ask"` under `always_ask`, or under `auto` with no determination. Add this branch:

```typescript
case "agent.tool_use":
case "agent.mcp_tool_use":
  if (event.evaluated_permission === "ask") {
    await client.beta.sessions.events.send(session.id, {
      events: [{
        type: "user.tool_confirmation",
        tool_use_id: event.id,
        result: (await approve(event)) ? "allow" : "deny",
      }],
    });
  }
  break;
```

You write `approve()`, which asks a person or applies your own rule. Answer `deny` when nobody is watching the run, and never answer `allow` to every paused call.